**Adding text to the model's context before a message is sent**

To give the model extra text just as a user message heads its way, a developer using the Claude Agent SDK for Python writes a hook for the `UserPromptSubmit` event. The SDK calls that function, and its return value carries the text. The returned dict has one outer key, `hookSpecificOutput`, holding `hookEventName` and the field that contains the injected string, `additionalContext`.

```python
return {
    "hookSpecificOutput": {
        "hookEventName": "UserPromptSubmit",
        "additionalContext": "Injected into the model's context",
    }
}
```